**Q: We already run a distributed SQL database that speaks the Postgres wire protocol. Can the Claude apps gateway use it as its store?**

No. The Claude apps gateway, the container that your developers' Claude Code signs in to and sends inference through, keeps its state in a PostgreSQL database, and that database has to be PostgreSQL itself. Databases that only implement the Postgres protocol, distributed SQL databases included, aren't supported.

You can choose how to host it: a PostgreSQL server that you run yourself and a managed PostgreSQL service are both fine. In either case, the database must be at the gateway's minimum supported PostgreSQL version or later, so check the version before you deploy.